Teams running Claude through AWS, Google Cloud, or Microsoft can have it think between tool calls, as can teams using the Claude API directly. On AWS, that covers Amazon Bedrock, its bedrock-runtime variant, and Claude Platform on AWS. On Google Cloud, both the Anthropic managed and Google managed Claude Models offerings qualify, and Microsoft Foundry does too. Interleaved thinking is stable on all of them, with Claude Opus 4.5 and Claude Haiku 4.5 still needing deprecated extended thinking and a beta.